**A curl command for listing external keys**

*Hi all, I'm pretty new to this and mostly copy commands into a terminal. I've got an Anthropic key saved in `ANTHROPIC_API_KEY` and want to list our organization's external keys. Where does the key go in the request?*

It goes in the `Authorization` header as a bearer token, meaning the word `Bearer` followed by the key. The full call to the Claude API's List External Keys endpoint is:

```bash
curl https://api.anthropic.com/v1/organizations/external_keys \
    -H 'anthropic-version: 2026-10-21' \
    -H "Authorization: Bearer $ANTHROPIC_API_KEY"
```

This command is for `api.anthropic.com`. Claude Platform on AWS and Google Cloud (Anthropic managed) use their own hosts and credentials for the same listing.